**Can an application be alerted when an agent is waiting on it?**

Yes. In Claude Managed Agents, which is in beta, a session may pause for input, for example when a tool under the `always_ask` permission policy needs your approval before it runs. You can follow the session's event stream to see this happen. If you would rather have a notification delivered at the moment of the pause, subscribe to webhooks.